**What an agent asked for after using a limited calculator**

Manual rounding and long chains of basic arithmetic led an agent to list additions it wanted. A decimal-precision parameter was one. Variable assignment and multi-line operations were proposed to simplify complex calculations, along with dedicated routines for standard deviation or pH. It also named functions to add: `log`, `exp`, `sqrt`, `round()`, `sum()`, `mean()`, `std()`, `math.floor()` and `math.ceil()`. The proposals concern the sample `calculator` tool and appear as agent Feedback in the Claude Cookbook's Python "Tool evaluation" notebook of September 10, 2025, whose code sets `claude-sonnet-4-6` as the model.